Showing a web search in place before the answer has finished arriving takes the same segment check that works on `session.transcript`, applied to each streamed snapshot. An app picks out the response entries, goes through `entry.segments`, and treats each segment as either text or activity from a server-side tool, one that runs on Anthropic's infrastructure. In the Claude for Foundation Models Swift package (beta, targeting the OS 27 betas), the entries for this come from the `transcriptEntries` property of each `streamResponse(to:)` snapshot:

```swift
for try await snapshot in session.streamResponse(to: "Top spaceflight news this week?") {
  for case .response(let entry) in snapshot.transcriptEntries {
    for segment in entry.segments {
      if let activity = entry.claudeServerToolActivity(for: segment) {
        if case .webSearch(let search) = activity.content { print(search.query) }
      }
    }
  }
}
```